Running a custom tool and returning its result to the session, with no approval step first, is the correct response to one permission outcome in Claude Managed Agents (beta). Suppose an agent calls a custom tool named `add_ticket_note`, which your application implements. Your code may add the note and send back the result when the call is still open and its `evaluated_permission` field holds the value `allow`.